`--profile cma-server` makes an `ant` CLI command use the profile written by terminal login to a self-hosted Claude Managed Agents server. It is passed in a terminal where `ANTHROPIC_BASE_URL` is set to the server's URL. The flag applies to commands other than `ant beta:worker`, which ignore it and reach the server through the variable. Developers who also use Claude Code must keep a different profile as the default. If they do not, Claude Code can send their token to the Claude API.